You search a Claude Enterprise MCP tunnel client's log and get nothing back in the first seconds. Repeat the search before you troubleshoot. A continued lack of any `relay authenticated` line, the sign that Anthropic accepted the connect token, points to the troubleshooting case "The tunnel client never connects". Lines that appear but omit one of your route names tell you to add that route. On Helm, a pod that never reaches `2/2` under `READY` is handled as "A rollout doesn't finish".